**Q: I resumed a conversation in my terminal while it was still up in the desktop app, and Claude Code showed a notice. Don't the two just stay in sync?**

They don't, and that is the point of the notice. Claude Code 2.1.354, released December 21, 2026, added a notice for when you resume a conversation in a terminal while it is still open in the desktop app or in another terminal. The reason is that the two can't see each other's work.

In practice, what Claude does in the resumed terminal session is not visible to the copy open in the desktop app, and the reverse holds too. The same applies when the other copy is a second terminal window.